To learn what changed between a before and an after chart, put both in a single `user` message: label, picture, label, picture, then the question last. The Python list below becomes that message's `content` in `client.messages.create(...)`, with the two variables holding base64-encoded PNG data. The layout extends to ordered material such as document pages, because Claude analyzes multiple images in one request jointly.

```python
content = [
    {"type": "text", "text": "Image 1:"},
    {
        "type": "image",
        "source": {"type": "base64", "media_type": "image/png", "data": image1_data},
    },
    {"type": "text", "text": "Image 2:"},
    {
        "type": "image",
        "source": {"type": "base64", "media_type": "image/png", "data": image2_data},
    },
    {"type": "text", "text": "What changed between these charts?"},
]
```